Which credential lets a production container reach its own session and no other? On a self-hosted Claude Managed Agents server, the environment key (`ANTHROPIC_ENVIRONMENT_KEY`) fails that test, since it works for all sessions in the environment, so leave it outside the container. The credential with single-session scope is the work item's secret. It lives in a file whose read access is restricted to the container's user, and the variable that names this file is `ANTHROPIC_WORK_SECRET_FILE`.